In a Claude Code `-p` run started without `--permission-prompt-tool` and without `--permission-prompts none`, a tool call can be refused because nobody is there to answer its prompt. If that prompt has no category, meaning that no `category` value of the OpenTelemetry `claude_code.safety_event` names its check, no safety event records the refusal. Find these calls through `tool_decision` events: select those with `"reject"` and a `source` of `"config"`, then keep the ones whose `tool_use_id` matches no safety event. This works only on v2.1.307 through v2.1.311, since later versions emit no safety events to compare against.